A sales team that wants consistent scoring across reps, with one uniformly structured doc per person at the pipeline meeting, needs everyone working from identical stage criteria, at-risk thresholds and document format. In Claude Cowork, those three things travel inside a skill once a user has tailored it, so the way to align the team is to share the customized `/pipeline-review` skill with teammates.